`default_config` and `configs` together express the recommended starting setup for `agent_toolset_20260401`, the prebuilt toolset of Claude Managed Agents. The first applies to all tools and sets the `auto` permission policy. The second overrides individual tools and disables both web tools:

```json
{
  "tools": [
    {
      "type": "agent_toolset_20260401",
      "default_config": { "enabled": true, "permission_policy": { "type": "auto" } },
      "configs": [
        { "name": "web_fetch", "enabled": false },
        { "name": "web_search", "enabled": false }
      ]
    }
  ]
}
```

Switch `web_fetch` or `web_search` on only for a job that needs it.